# Questions about lost messages and leftover files in Claude Code

**My SSH session in the Desktop app says `Claude no longer has the earlier messages`. How do I keep working?**
You have two routes with one result. The **Start fresh** button begins anew, and so does sending your next message.

**Claude Code printed `Can't save conversation to <folder>`. What should I do before quitting?**
Run `/export`, which keeps a copy of the conversation, and do it before you exit. The same advice holds for `Can't save this conversation`.

**Why might that folder be unusable?**
One thing to check is the path the message shows. A file or a broken symlink can be blocking it. Move the file out of the way, or repair the symlink.

**What do I do with `This conversation is still filed under the worktree or folder that it left`?**
Look for the command that Claude Code prints with the message. Run it to resume the conversation.

**I rewound my code to a checkpoint, and files that Claude made later are still there. Why?**
If you saw `Kept N files created since then, because a restore failed`, Claude Code left those files in place because of the failed restore. The `N` is the number of files kept. Removing them is up to you, so delete the ones you don't want.